**Pydantic support in `anthropic` 1.x**

Pydantic v1 and Pydantic v2 are both still supported by version 1.x of the `anthropic` Python SDK, so a project upgrading from 0.x keeps whichever one it has. The environment changes are limited to the Python 3.10 minimum, the `anthropic` requirement itself, the `httpx-aiohttp` pin and the `httpx`/`httpx2` declarations, where `httpx2` is the fork of `httpx` that 1.x uses for HTTP. Everything else about the environment stays as it was.